**Q: I'm new to this and already have an API key from our main Console workspace. Where do I put it so that Claude Desktop on 3P uses it, and is reusing it fine?**

The setting is `inferenceAnthropicApiKey`, a string in the managed configuration that has been available since Claude Desktop 1.8089.0. Its label in the app is **Claude API key**, and it holds the static key for the Claude API when `inferenceProvider` is `anthropic`.

Don't reuse the key from your main workspace. A static key sits on every device, and any API key of a Console workspace can access the files uploaded to that workspace. Create the key in a workspace that you use for nothing else. To sign in through the browser or use a helper script instead, change **Credential kind**.